**Q: I read Anthropic's support article about the May 2024 terms change. That's the whole thing, correct? No need to open the actual terms?**

Not quite. Anthropic's support article on the Consumer Terms of Service changes that took effect May 1, 2024 gives only a high-level overview. It says the update clarified how users can pay for and manage a subscription to consumer services like Claude Pro when they bought it via an app, but it doesn't reproduce the terms. The complete text is in the updated Consumer Terms of Service document, and Anthropic encourages users to read that document in full.